**Letting the server try another model after a policy decline**

When a request in a Claude API beta Message Batch is declined for policy reasons, the server can retry it on substitute models. The first substitute is tried, then the second if the first also declines, and so on. This is switched on per request with the `fallbacks` parameter in `params`, given either a list of models or the string `"default"` for the server-defined configuration of the requested model. On a model without fallback support, the list form fails with a 400, and `"default"` produces no retry, leaving the decline in place.